**`desktop_extension_allowlisted` and `desktop_extension_removed_from_allowlist`**

These two activity types in the Claude Compliance API feed, `GET /v1/compliance/activities`, track an organization's allowlist of desktop extensions. `desktop_extension_allowlisted` is recorded when a desktop extension is added to the organization's allowlist. `desktop_extension_removed_from_allowlist` is recorded when one is taken off it. In both activities, the `extension_id` string holds the DXT extension ID, the identifier of the desktop extension that was added or removed.